**Q: To get the Claude Sonnet 5.5 card, can I take the Claude Sonnet 5 link and change "5" to "5-5"?**

That edit alone doesn't produce the listed address. Each of the two models has its own system card, and the URLs differ in two places:

- Claude Sonnet 5: https://www.anthropic.com/claude-sonnet-5-system-card
- Claude Sonnet 5.5: https://www.anthropic.com/document/claude-sonnet-5-5-system-card

Besides the version changing from `5` to `5-5`, the Claude Sonnet 5.5 address has a `/document/` segment after the host name, which the Claude Sonnet 5 address lacks. Copy the full link for whichever model you need, since each card is Anthropic's detailed documentation of that single Sonnet version.